The code `cannot_remove_last_rbac_role` tells an Admin API caller that the request would leave the Claude Console organization without an admin. It comes with a 400 status and appears in the response's `error.details.error_code`. The remedy is a change of order: make someone else an admin first, then send the request again.